**Why does `usage` on my result message look so small in a multi-turn chat?**

*I'm using the Claude Agent SDK in streaming input mode. After five user messages, the `usage` on the newest result shows barely any tokens. Shouldn't it have grown?*

No, `usage` isn't cumulative in that mode. Streaming input mode lets a single `query()` call carry several user turns, and every turn ends with its own result message. The `usage` field on a given result describes that one turn only. It is also narrower than the turn itself: it counts the main agent loop and leaves out any subagents the turn spawned. For figures that grow across the call, read `total_cost_usd` or `modelUsage` (`model_usage` in Python), which hold running totals.